# How to keep dynamic workflows off in Claude Code sessions that use an LLM gateway

The Claude Code admin settings page (claude.ai/admin-settings/claude-code) lets an admin turn off the dynamic workflows feature. That switch has a gap: when `ANTHROPIC_BASE_URL` points a session at an LLM gateway, a service that forwards model requests to a provider, developers can run dynamic workflows in that session anyway. These steps close the gap while leaving the gateway usable.

**1. Recognize an affected session.** Run `/status` in Claude Code and find the `Organization policy` line. In a gateway session it shows:

```text
not fetched with a custom ANTHROPIC_BASE_URL
```

A session with this message is one where the admin-page switch does not prevent dynamic workflows.

**2. Set the key in managed configuration.** In a managed settings file or an MDM policy, give `disableWorkflows` the value `true`:

```json
{
  "disableWorkflows": true
}
```

This keeps dynamic workflows off in gateway sessions too.

**3. Repeat the key in every delivery source.** Some organizations supply managed settings through several sources at once, for example a file together with server-managed settings. In that case, add the same `disableWorkflows` key to each of them rather than to only one.

**4. Distribute the change.** Deliver the updated managed settings file or MDM policy to the machines whose developers use the gateway. The setting belongs in managed configuration, so turning the feature off again on the admin settings page is not a substitute for this step.